**Where's the button to turn on Microsoft 365 in Claude? I own our Team org, and a contractor on Pro is asking me the same thing.**

You and the contractor take different routes. On Team and Enterprise plans, a Claude organization Owner enables the Microsoft 365 connector under Organization settings > Connectors. Click "+ Add" at the top of the page, choose "All available," find Microsoft 365, and click "Add to your team." Members can then connect individually.

Free, Pro, Max, and Ultra plans have no such enabling step. Your contractor opens Customize > Connectors, finds Microsoft 365, clicks "Connect," and picks "Work or school account" if asked.

On either route, a work or school account also needs a Microsoft Entra Global Administrator's one-time consent for its tenant.